**Request schema and verdict schema**

The request schema and the verdict schema are the two message formats defined by Inference hooks, the Claude Enterprise-only feature that holds checked content for an outside decision before Claude processes it. The request schema describes what the AI security server receives. The verdict schema describes what the server sends back, which carries its allow or deny decision. A developer building the server works with both: incoming calls are read according to the first, and replies are written according to the second.